**`claude plugin details`**

`claude plugin details` takes a plugin's name and reports what that Claude Code plugin adds to Claude's context. It is a shell command and is not typed at the prompt of a running Claude Code session.

```bash
claude plugin details formatter
```

The plugin must be loaded for the command to read it. Loaded means one of three things: it is installed, it is in a skills directory, or it is passed with `--plugin-dir` in the same command.

```bash
claude --plugin-dir ./formatter plugin details formatter
```